The Copilot Money connector, which links the Copilot Money personal finance app to Claude, is currently read-only. Read-only means that it can view a user's Copilot Money data but cannot alter it. According to Copilot Money's listing in the Claude marketplace, the connector cannot change transactions, categories, or budgets. The listing uses the word "currently", so the limit describes the connector's present state.